`BetaMessageIterationUsage` is the entry type in `usage.iterations` of the Claude beta Messages API that gives token usage for a sampling iteration.

```
type: "message"
cache_creation: BetaCacheCreation or null
cache_creation_input_tokens: number
cache_read_input_tokens: number
input_tokens: number
model: Model or null
output_tokens: number
```

Its `type` is always `"message"`. The two cache counts, `cache_creation_input_tokens` and `cache_read_input_tokens`, default to 0. Alongside `input_tokens`, `output_tokens` and `cache_creation`, the entry carries `model`, which holds a `Model` or null.